Before a drug trial opens, a site lab manager asks the protocol writer exactly which blood and urine tests participants will need and whether they must skip breakfast.

If the writer used the clinical-trial-protocol skill from Anthropic's healthcare plugin (repository anthropics/healthcare), Section 8.2 of the draft follows its laboratory specification. Hematology is a complete blood count with differential, run on an automated hematology analyzer, and fasting is not required for it. Chemistry is a comprehensive metabolic panel, with creatinine clearance calculated by the Cockcroft-Gault equation; the protocol specifies whether fasting is required for glucose. Coagulation tests (PT/INR and aPTT) and urinalysis, by dipstick or microscopic examination, are added only if relevant. Reference ranges are the local lab's normal ranges, and test timing follows the Schedule of Activities.